**Q: My provider's access tokens aren't JWTs. Can I still use it for my MCP server?**

You can, but you need a different validation method from the one in the example code. The TypeScript, Python and C# example servers in the Model Context Protocol (MCP) authorization tutorial need signed JWT access tokens, and as written they accept tokens signed with RS256.

If your authorization server issues another token format, your MCP server needs another way to validate tokens, such as a vendor SDK or an introspection endpoint. The server's duties stay the same with any format. Before processing a request, it validates the token and checks that it was issued for this server, and it returns `401` for an invalid or expired token.